**Getting the Zoom wrapper in a React Native component**

The partner-built Zoom plugin, kept in the GitHub repository anthropics/knowledge-work-plugins, is a Claude plugin for planning, building and debugging Zoom integrations. Its React Native Meeting SDK skill includes a short example called the Provider Hook Pattern, whose guidance is to use the wrapper context consistently. In this example, the wrapper is the object that a component obtains from the `useZoom` hook and on which it calls meeting methods.

1. Import two names from the package `@zoom/meetingsdk-react-native`: the provider, `ZoomSDKProvider`, and the hook, `useZoom`.
2. Inside the component that acts on meetings, call the hook and keep its result with `const zoom = useZoom();`.
3. Call meeting methods on that object. The example names three of them: `zoom.joinMeeting`, `zoom.startMeeting` and `zoom.cleanup`.
4. Hold those calls until the provider has finished initializing.

The example puts the first three steps into a component named `MeetingActions`:

```tsx
import { ZoomSDKProvider, useZoom } from '@zoom/meetingsdk-react-native';

function MeetingActions() {
  const zoom = useZoom();
  // zoom.joinMeeting / zoom.startMeeting / zoom.cleanup
}
```

The three methods appear only in a comment, so the example shows where they are reached but not which arguments they take. The fourth step comes from the one warning attached to the code: "Do not call wrapper methods before provider initialization is complete." It covers wrapper methods in general, so it applies to `zoom.cleanup` as much as to joining or starting a meeting.